Prompt caching on the Claude API significantly reduces latency and cost, subject to one strict condition: the beginning of the prompt must be byte-for-byte identical to that of a recent request. Small changes break the match. Reordering a tool, interpolating a timestamp into the system prompt, or editing an earlier message can each invalidate the cache, and the invalidation happens silently.